**Q: How do I find out what an MCP server can do? Is there a message for that?**

Yes. In the Model Context Protocol (MCP), the client sends a `ListToolsRequest`, which amounts to asking the MCP server "what tools do you provide?" The server answers with a `ListToolsResult`, which holds the complete list of tools it makes available.

Suppose your application's server contains an MCP client connected to a GitHub MCP server. Your server asks the client for the tool list, the client sends `ListToolsRequest` to the GitHub MCP server, and `ListToolsResult` comes back with all of that server's tools. Your server can then include those tools in its request to Claude, alongside the user's question.